**License for a Claude plugin**

A license is optional for loading a Claude plugin and mandatory for publishing one: Anthropic's directory doesn't list a plugin until it has a license. Either of two things satisfies the requirement. The author can add a `LICENSE` file to the plugin folder, or set the `license` field in the manifest, `.claude-plugin/plugin.json`:

```json
"license": "MIT"
```

Validation blocks a submission that has neither the file nor the field.